# Dimensions and values in the Usage and Cost Analytics API, compared with the legacy reports

The beta Usage and Cost Analytics API describes usage in a different vocabulary from the legacy Usage and Cost API. A dimension is an attribute that rows are filtered or grouped by, and several of them changed name or value.

Identity is now expressed through the actor, the identity behind a request. One filter, `actor_ids[]`, replaces both `account_ids[]` and `service_account_ids[]` and takes the same tagged IDs. Grouping uses `actor` or `actor_type`, and the ID is read from `actor.user_id` or `actor.service_account_id`. The `context_window[]` filter became `context_windows[]`. The cost report's `description` string no longer exists; `model`, `cost_type`, `token_type`, `context_window`, `service_tier`, `inference_geo`, and `speed` take its place and can all be grouped in a single request.

The meaning of `null` shifted too. The default workspace, formerly `workspace_id: null`, appears under its real ID. Usage without an inference geo or service tier, formerly labeled `"not_available"` and `"standard"`, has `null` in those fields, although `inference_geos[]=not_available` still selects geo-less rows. A usage row with `model: null` is how code execution appears, which the legacy usage report left out.

Metrics grew richer. Both endpoints add `requests`, and usage rows add `total_tokens`. Cost rows name the actual tier rather than only `standard` or `batch`, and give `amount` to six decimals (`"123.450000"`) beside `list_amount`.

Claude Enterprise organizations differ in three ways. The legacy `/v1/organizations/usage_report/messages` and `/v1/organizations/cost_report` endpoints aren't available to them. Their rows hold `null` in `workspace_id` and `api_key_id`, so the default-workspace change doesn't apply. Their usage totals can exceed the legacy figures, because products such as Cowork, text chats in Claude, and Claude Code in the terminal are counted.